`config-guide`, a skill in the claude-tag-troubleshoot plugin for Claude Code, states in its `when_to_use` frontmatter field which questions it is meant for. These are how to set up @Claude; how agent scopes, agents or profiles work; how configuration inherits across workspace and channels; how to add a GitHub repo or connection; and what the best practice is for read versus write access.